A design review at a recipe-history archive cites Anthropic's team numbers as evidence of how a crowd of parallel agents responds to seeing a clock. The reviewer is reading too much into them.

In those experiments, the team was a Claude Opus 5.5 lead agent with a tool for starting helper agents of the same model, with no cap on how many. The lead rarely used it. Without the time changes (a sentence saying that time matters and an elapsed-seconds clock), it started a helper in 5 of 300 attempts on the DRACO research benchmark, 13 of 1,479 on Humanity's Last Exam, and none of 280 on Anthropic's physics set.

So the team results mostly show the lead working alone, with the team's own instructions and tools. An archive whose design delegates heavily should log how often helpers start and measure its own runs.